# Decision guide: which Better Stack skill fits the moment

The Better Stack plugin for Claude includes six named skills: dashboard-builder, connect-betterstack, collector-queries, chart-styling, chart-generation and chart-alerts. A skill here is a guide or reference meant for a particular kind of task. This guide covers three of them whose marketplace descriptions state a clear trigger.

**Has the user just installed the plugin, or asked to get it set up?**
That situation calls for connect-betterstack. The skill does two things: it makes the connection to the Better Stack MCP server, and it checks that the server works.

**Are the queries finished and the charts about to be made?**
This is the point for chart-generation. The listing's instruction reads: "Load right before creating charts - after the queries are built with the query skills." When the queries do not exist yet, the query skills come first. Once loaded, chart-generation serves as the complete reference for the chart types, units and settings available on Better Stack dashboards.

**Does the user want alerts?**
Creating and managing Better Stack chart alerts is the subject of chart-alerts. Any of three requests is a reason to load it:

1. setting up alerting,
2. creating alerts on charts,
3. configuring monitoring thresholds.

The three triggers differ in kind. An installation or a setup request prompts connect-betterstack, a stage in the workflow prompts chart-generation, and the content of a user's request prompts chart-alerts.